When a Claude Team or Enterprise organization requires single sign-on (SSO), that requirement stays in force for logging in to Claude, even for users who enter other apps with their Claude accounts. An owner asking whether this route skips SSO for Claude gets a no. The beta feature that leaves the requirement intact is signing in to other apps with Claude.